**Q: We switched a channel to Claude Tag and now code requests go nowhere. Our developers all had GitHub working through their linked accounts before. Shouldn't that still apply?**

It doesn't carry over. The New version (Claude Tag) starts with no access of its own, and GitHub repositories and other connections from individual users' linked claude.ai accounts are not inherited. The earlier Claude in Slack answered as each person and used that person's connectors, whereas Claude Tag has one identity for the team.

Until an admin configures access, a code request in a switched channel has nothing to clone. Have the admin add connections through Claude Tag setup, and configure GitHub access specifically for code work.